An automation that manages service accounts or federation for a Claude Console organization can't do that work with a Console Admin API key. The same key is, by default, unable to perform sensitive actions, so an onboarding script that invites new members runs into a similar limit under the default setup. Both tasks point to the other admin credential, a token with the `org:admin` scope, which is the only option for service accounts and federation and the default-only option for sensitive actions.